**Legacy ZDR** (Legacy Zero Data Retention) is a card on a workspace's Data retention page in the Claude Console, and selecting it takes the workspace off Enterprise Frontier Safeguards (EFS, in beta). On Claude Models on Google Cloud (Anthropic managed), the way to use EFS again afterward is to create a new workspace on the **Enterprise Frontier Safeguards** card.